**What did Anthropic add to Claude for Legal in late October 2026, and why?**

On October 28, 2026, Anthropic introduced ready-to-use artifacts for legal work as part of Claude for Legal. Legal professionals can adapt these artifacts with their own data and connectors, fit them to how their teams work, and share them with colleagues across the business. Anthropic tied the release to what it had been hearing. It said that since it launched Claude for Legal in May, the most common requests from legal teams had been for two things: simpler setup, and easier ways to work with colleagues.